# Choosing where to start with Zoom RTMS, by goal

Zoom Realtime Media Streams (RTMS) delivers live Zoom media to a backend. The `zoom-rtms` skill, part of the partner-built Zoom plugin in the anthropics/knowledge-work-plugins repository, routes developers to different guides depending on what they want to do.

**If the goal is meeting transcripts,** begin with the SDK Quickstart, which uses the `@zoom/rtms` SDK. The skill recommends the SDK in general and calls it the fastest approach for this case. Next comes the transcript configuration in the Media Types reference, and then the AI Integration guide, which covers Whisper, Deepgram and AssemblyAI.

**If the goal is recording meetings,** start with audio and video configuration in Media Types, use the SDK Quickstart for receiving media, and then read the audio recording part of the AI Integration guide, which covers gap-filled recording.

**If you need full control over the protocol,** skip the SDK and begin with the Manual WebSocket example, a raw implementation of the RTMS protocol that the skill marks as the place to start for this need. It then points to Connection Architecture, the Data Types reference of message types and enums, and the Connection reference.

**If you are deciding which data to receive,** the skill lists five configurable media types: audio, video, transcript, chat and screen share.

**If something is already failing,** go to the Common Issues guide. The problems that the skill names for it are connection problems, duplicate webhooks and missing data. For connection errors in particular, it suggests following that checklist with Connection Architecture, to verify the flow, and the Webhooks reference, for validation and timing.